"Should we just write our own?" asks a developer on a fishing-charter booking bot, sketching a helper that would call Claude for a recap, send that recap as an ordinary message, and keep the last few turns after it.

For a new build, the answer is no. A self-built summarizer is the right choice when two things hold: the app already runs one, and it replaces the whole history with the summary. The sketch meets neither condition. Nothing exists yet, so the team would have to write the summarization call, its prompt and the history rewrite. It also keeps turns, and on Claude models with preserved thinking, the thinking in those kept turns fails the prefix check. Compaction on demand, a beta Claude API feature in which Claude writes the summary on the server when the app asks, can keep recent turns and, under certain conditions, their thinking.